**Three patterns for response metadata in the Anthropic SDKs**

Response metadata here means the request ID, which the Claude API sends in the `request-id` header, and other headers such as `anthropic-workspace-id` and `anthropic-organization-id`. After a successful call, the SDKs fall into three groups.

*Group one: the ID sits on the response object.* Python and TypeScript expose `_request_id`, and Rust exposes `request_id()`. The shortcut covers the request ID; other headers come from the raw-response accessor, which is `with_raw_response` in Python, `.withResponse()` in TypeScript and `.with_response()` in Rust.

```python
client = anthropic.Anthropic()

message = client.messages.create(
    model="claude-sonnet-5",
    max_tokens=1024,
    messages=[{"role": "user", "content": "Name a prime number."}],
)
print(message._request_id)
```

*Group two: everything goes through the raw response.* C# uses `WithRawResponse`, Go uses `option.WithResponseInto()`, Java uses `.withRawResponse()`, and PHP uses `->raw`. The same accessor yields the request ID and any other header.

*Group three: middleware.* Ruby is alone here. Middleware supplies the request ID of a successful call, and the same middleware reads the remaining headers.

The grouping disappears when the API returns an error response. The SDK error then carries the ID in every language, and only the spelling varies:

- `request_id` in Python and Ruby
- `request_id()` in Rust
- `requestID` in TypeScript
- `requestId()` in Java
- `RequestID` in C# and Go
- `getRequestID()` in PHP

Capitalization differs between close neighbors: TypeScript and PHP end the name in `ID`, whereas Java ends it in `Id`.